Claude Code's diff mod, which provides the `/diff` pane, waits after a slow fetch of the repository's changes. Changes that arrive during that wait are read when it ends, so an open pane still ends on the latest state. Opening the pane, `/diff`, switching the comparison base, `/clear` and `/resume` skip the wait, although they still queue behind a fetch already running. An open nobody asked for skips the wait only on its first ask; later asks hold until the wait ends, and then one runs.